State that outlasts a session, updates that propagate at once to every connected client, and TypeScript typing backed by generics and schemas are three aims of one design for an email agent's interface. Three more go with them: keeping data manipulation apart from presentation, reusing one state across different views, and making it easy for users to add their own state types and components. Together these are the design goals of the UI State and Components Specification, written for the email-agent demo in the anthropics/claude-agent-sdk-demos repository.